**Q: I'm reading through Claude for Manufacturing and trying to map dependencies. What uses the CAD adapter?**

Three callers use `cad-adapter.md`, the reference that defines how the Claude for Manufacturing plugin works with its CAD backend, Fusion.

The first is `design-space-explore`, which makes variants of an existing model. The second is step 7 of `rfq-to-quote`, the design step, which builds, adapts or imports an estimating model depending on what the customer supplied. The third is the CAM path of `quote-build`.

That CAM path comes after the other quoting work. It produces setups, operations, toolpaths and machining time, and it does so on the model that `rfq-to-quote` built and the estimator confirmed.